**Troubleshooting: the Claude Platform cost analytics endpoint shows nothing, or too little**

*Symptom.* `GET /v1/organizations/analytics/cost`, part of the Usage and Cost Analytics API (beta), returns an empty `data` list or a smaller total than expected, with no error.

*The data has not landed yet.* Look at `data_refreshed_at`, the response field that marks where complete data ends. When `data` is empty and `data_refreshed_at` is `null`, nothing has arrived for any part of the range. Data usually arrives within 4 hours and sometimes needs up to 24. For results that stay stable, keep `ending_at` no later than a `data_refreshed_at` value from an earlier response.

*A filter matches nothing.* The API does not reject an unknown ID or a misspelled `models[]` value. It simply finds no matching rows. In a Claude Enterprise organization, filtering on `api_key_id`, `workspace_id` or `service_tier` has the same silent effect. Remove filters one at a time until rows appear.

*The traffic runs under a Priority Tier commitment.* Those requests show up on `/v1/organizations/analytics/usage` with `service_tier: "priority"`, yet they contribute zero token cost on `/cost`. The fee for the commitment is absent from this data altogether.

*The request went to another region.* On Claude Platform on AWS, a request covers only the workspaces in its endpoint's region, so workspaces elsewhere are missing from the total. There the calls are authorized by the IAM actions `ListAccountUsage` and `ListAccountCost`.

*The total differs from the bill.* Even a closed month can be revised later. The invoice is the record of billed amounts.